When a runner gives failed eval cases another try, one case can have several grades, several transcripts and several usage records, and the results depend on which of them is written out. A developer about to tune a Claude-powered app should find that out first. The default treatment is that success reached only through a retry does not earn a pass, and departing from it should be the developer's deliberate decision. This is the strict per-attempt scoring used by `/claude-api hillclimb`.